Searching, reading, listing, and showing are the four operations Claude can perform on content from Claude Academy, Anthropic's free learning site. Each has its own read-only tool: keyword search uses `search_academy`, reading one item uses `get_content`, browsing what is published uses `list_content`, and displaying an item uses `show_content`. One Model Context Protocol (MCP) server, at https://academy.claude.com/mcp, exposes this set of tools, and that server is the Claude Academy connector.